**Handling refused requests when migrating to Claude Fable 5.2**

An application moving from Claude Fable 5 to Claude Fable 5.2 needs a code path for refusals. It detects one by checking whether `stop_reason` is `"refusal"`, and it learns the category from `stop_details.category`. Developers on the Claude API or Claude Models on Google Cloud (Anthropic managed) can also consider a refusal fallback, which moves the conversation to another model. The beta option for those two platforms is `fallbacks: "default"`.